`ActionResult` is what a TypeScript action handler returns in the email-agent demo (anthropics/claude-agent-sdk-demos), and its `components` array names a component to render. The entry holds `instanceId`, `componentId` and `stateId`. In the example below, `'my_component'` matches the React component's key in the `componentRegistry` object, and `stateId` matches the `id` of the UI state template, `'my_state'`.

```typescript
const stateId = 'my_state';

return {
  success: true,
  message: `Added "${params.name}"`,
  components: [{
    instanceId: `comp_${Date.now()}`,
    componentId: 'my_component',
    stateId
  }]
};
```